# Decision guide: desktop extension or remote connector in Claude Desktop

Both desktop extensions and remote connectors give Claude access to outside resources. A desktop extension is an installable package that runs a Model Context Protocol (MCP) server on the user's own machine for Claude Desktop. The deciding question is where the resource lives.

**Choose a desktop extension when Claude has to read or change something on the machine.** Desktop extensions reach local resources that remote connectors cannot. These include:

- The filesystem itself, accessed directly for code editing and Git operations.
- Tools installed locally, such as Docker, IDEs and databases.
- Desktop applications, controlled through their local APIs.
- Hardware, for specialized workflows.

**Consider a desktop extension when the system sits behind the company firewall.** An extension can connect to internal wikis, JIRA, Confluence and similar systems without those resources being exposed on public infrastructure. It can also query private databases and APIs with no VPN configuration, and it can connect to on-premises systems like SAP, Oracle and custom applications.

A few sample requests show how this plays out. A developer who wants Claude to edit files in a local repository and make Git commits needs filesystem access, so a desktop extension fits. An engineer who wants Claude to work with the Docker installation on a laptop is asking for a locally installed tool, which points the same way. An analyst who needs answers from an on-premises Oracle system can reach it through an extension without publishing that system to public infrastructure.